**Foreign qualification gaps in the entity-compliance audit**

The foreign qualification check is one part of the health audit in the entity-compliance skill of Anthropic's claude-for-legal corporate-legal plugin. Working from the entity table in the plugin's CLAUDE.md practice profile, it lists states in the company's operational footprint (offices, employees) where entities are not foreign qualified. Claude only raises the question and cannot determine presence independently, so the attorney must confirm operational presence. The skill also does not decide whether foreign qualification is required in a given state, because that depends on facts about business activity.